When customer data trains a SaaS vendor's models, the customer subsidizes the vendor's product and may leak competitive information. A buyer therefore usually says no to a clause explicitly granting use of Customer Data, Customer Content or Usage Data for AI training, model improvement or ML development. A vendor sees the same clause differently: revenue if it gets the right, reputation risk if it abuses it. That two-sided view is the position of the saas-msa-review skill in the commercial-legal plugin of Anthropic's claude-for-legal repository.